Python code that wants the Claude API to clear a system entry once a later user message exists needs the beta for turn-scoped system messages on its request. For Claude Fable 5.1, the Anthropic Python SDK call names that beta in a list:

```python
response = client.beta.messages.create(
    model="claude-fable-5-1",
    max_tokens=16000,
    betas=["mid-conversation-system-clear-at-2026-08-21"],
    tools=tools,
    messages=messages,
)
```

The method is `client.beta.messages.create`, where `client` is `anthropic.Anthropic()`. To annotate the history, the tool definitions and the results, the code imports `BetaMessageParam`, `BetaToolParam` and `BetaToolResultBlockParam` from `anthropic.types.beta`.